A product manager named Oyelaran has a large backlog of old newsletters clogging his inbox. Running Anthropic's email-agent demo (claude-agent-sdk-demos repository) on his laptop, he wants one click to clear them out and tell him how many were moved.

The bulk email operation pattern in the demo's action-creator skill covers this. An action is an operation triggered by a chat button, and this pattern has it search emails, filter them, apply an operation to each one, and return a count. The skill's code calls `context.emailAPI.searchWithGmailQuery(query)` with a Gmail-style query such as `"from:sender after:2024/01/01"`, then archives each match by its `messageId`:

```typescript
const emails = await context.emailAPI.searchWithGmailQuery(query);
for (const email of emails) {
  await context.archiveEmail(email.messageId);
}
return { success: true, message: `Archived ${emails.length} emails` };
```

The returned message uses `emails.length`, so Oyelaran sees the number of archived newsletters in the chat after the click.